Request-header authentication is the method to use when an observability endpoint receives OpenTelemetry spans from Claude Platform on AWS. The destination, which holds the endpoint's OTLP URL and its credentials, supplies a header such as `authorization` that the endpoint can check. Avoid an IP allowlist for this job, because the addresses that Claude Platform on AWS delivers from can change.